**Framing a workshop agent around a human job**

When documenting an agent for anthropics/agent-sdk-workshop, the author pictures a person doing the same work and records two details about them: the things open on their screen and the decision in front of them. Those answers sit alongside an account of the mock data's contents and the situation that the agent faces. In the repository's agent README template, all of this material belongs under the heading "The scenario".